Removing a Slack channel from Claude Tag through Terraform also removes its earlier sessions and memory, and by default Terraform declines to do it. A preparatory apply has to come first, whether the goal is to destroy the resource or to replace it. That apply sets `deletion_protection = false` and, when Claude is on in the channel, `enabled = false` in `settings`. The guard is the `deletion_protection` argument, `true` unless changed, on `anthropic_beta_claude_tag_slack_channel` in the Anthropic Terraform provider.